**Does the Small Business plugin come with a voice profile already filled in?**

No owner profile is built when the plugin ships. The `voice-profile.md` file in Anthropic's Small Business plugin, from the knowledge-work-plugins repository, contains only a worked example for a sample owner, Ray Okonkwo of Okonkwo Mechanical, which illustrates what a finished profile looks like. The Profiles section at the end of the file holds a placeholder: "No profile built yet. The first one gets written here." The first real voice profile, the description of how the actual business owner writes, gets written into that Profiles section.